**Worked example: a study plan for a product-manual assistant**

Priya is building an assistant that answers questions about a set of product manuals, many of them PDFs, and she wants to use Claude with Amazon Bedrock. She opens the Claude Academy course "Claude with Amazon Bedrock" and matches her open questions to its modules.

Her first question is how to find the right passages. That points to the module on Retrieval Augmented Generation (RAG). She lists its lessons: text chunking strategies, text embeddings, the full RAG flow, implementing that flow, BM25 lexical search, a multi-search RAG pipeline, reranking results and contextual retrieval.

Her second question concerns PDFs and citing sources. Those lessons are not in the RAG module. PDF support and citations belong to "Features of Claude", together with extended thinking, image support, prompt caching and the rules of prompt caching.

Her third question is how to give the assistant a lookup function. The tool use module fits, and it comes before RAG in the course. It starts with tool functions and JSON Schema for tools, then goes through handling tool use responses, running tool functions, sending tool results and multi-turn conversations with tools. Its remaining lessons cover adding multiple tools, batch tool use, structured data with tools, flexible tool extraction and the text editor tool.

Priya writes her plan in course order: tool use, then Retrieval Augmented Generation, then "Features of Claude". Each of the three modules closes with its own quiz.